# Briefing: OffDeal, an investment bank run on one Claude-based agent

**The firm.** OffDeal is a North American investment bank that Anthropic's customer case study calls AI-native. Its clients are founder-led businesses that want to sell their companies. Bankers and software engineers work in pairs of disciplines to deliver full-service mergers and acquisitions (M&A) advisory to businesses earning $1 to $20 million in annual profit. The case study describes this segment as the largest part of the market by deal count and historically the least served.

**The staff.** Engineers outnumbered bankers when CEO and founder Ori Eldarov was interviewed. "I think we're the only investment bank in the world that has more engineers than bankers," he said. "We have 5 engineers and 4 bankers right now."

**The agent.** Nearly all of OffDeal's AI workloads run through Archie, a single general-purpose agent built on the Claude Agent SDK, which is a collection of tools for building agents on top of Claude Code. Archie replaced more than 12 independent agentic workflows. It is connected to more than 20 data sources and does work in every phase of a deal.

**Reported results.** The case study gives three capacity figures:

- Each banker managed 5 to 8 concurrent deals, with AI handling work across the deal lifecycle.
- Each banker met 2 to 3 new potential clients per day, supported by AI-generated prep and materials.
- In its first year, the firm closed 8 deals totaling $91M in transaction value, and it did so with a team of two bankers.

The team of two belongs to the first-year result, while the count of 4 bankers is the one that Eldarov gave at the time of the interview.